**Q: I use Claude mostly on my phone. Can I top up there? I also can't find automatic top-ups anywhere in the app.**

Part of this works on mobile. In the Claude mobile apps, where in-app purchases are available, you can buy usage credits and set a spend limit. Usage credits are the pay-as-you-go balance that lets Pro, Max, and Ultra subscribers continue after reaching their plan's included limits. The automatic top-up you're looking for is called auto-reload, which buys more credits when your balance falls below a threshold you choose. Auto-reload is only available on the web, which is why the mobile app doesn't show it. To use it, open Settings > Usage in Claude on the web.